A Zoom account on a Business, Education, Enterprise or Partners plan, grouped together as Business+, can send 80 requests per second to Light-category endpoints of the main REST API and 60 per second to Medium-category endpoints. A Pro account gets 30 and 20 per second. A Free account gets 4 and 2 per second, with daily caps of 6,000 Light and 2,000 Medium requests. These figures come from the rate limiting guide of the Zoom plugin in Anthropic's knowledge-work-plugins repository.